Picture a recipe app that requests nothing beyond a user's account identifier, name and email address. A person who belongs to no Claude organization can still complete that login, provided the developer hasn't limited the app to the developer's own organization. This is how organization membership works for identity-only requests in Sign in with Claude, which is a beta feature of Claude Platform.